Three conditions must be met before code merges into the FreshTrak pantry platform: a human engineer approves it, automated tests pass, and the pull request has had at least one round of Claude-assisted code review. Deeper work, meaning migrations, multi-service changes and larger refactors, happens in Claude Code. Engineers also brief Claude Tag in Slack, and it goes through the codebase, opens a pull request and leads review rounds ahead of the CI/CD pipeline. Anthropic's case study describes this as the practice at Mid-Ohio Food Collective.